Elena edits a trade magazine and used to circulate her house style instructions for Claude as a document. Writers tweaked their copies, old versions lingered, and former staff kept theirs.

Sharing a skill, a workflow she created for Claude, solves these problems on a Team or Enterprise plan. Shared skills are view-only: her writers can enable and use the skill, but they can't edit its contents. When Elena changes the rule on headline capitalization, recipients automatically get the updated version at next use, and she doesn't need to resend anything.

She also controls who has it. Elena can remove someone's access at any time, for instance when a writer moves to the events team. If a recipient leaves the organization, their access is removed automatically.